**Q: Isn't "Events of Special Interest" in the clinical-trial-protocol skill's template just for oncology studies?**

No, oncology is only an example there. Section 8.3.8 of `FDA-Clinical-Protocol-Template.md`, from Anthropic's anthropics/healthcare repository, covers any other events that merit reporting to the sponsor, study leadership, the Institutional Review Board (IRB) and regulatory agencies. It mentions that oncology trials often capture secondary malignancies. It also takes in reportable events that earlier parts of the protocol did not already include, such as cardiovascular and death events, medical device incidents (including malfunctions), laboratory test abnormalities, and overdose of the study intervention, meaning the drug, biologic or device under study. Fill in 8.3.8 if it applies to the trial, and otherwise note it as not applicable.